To keep a drone firmware project's layout intact, a developer plans a preparation step that builds an empty folder tree in the sandbox before any code is attached. He expects a nested destination to fail when its folder is missing.

That step can be dropped. When Claude Managed Agents (beta) mounts a file, parent directories are created automatically, so a nested `mount_path` works on its own. With the Python SDK on the Claude API, he lists the destinations at session creation:

```python
session = client.beta.sessions.create(
    agent=agent.id,
    environment_id=environment.id,
    resources=[
        {"type": "file", "file_id": "file_ghi789", "mount_path": "/src/main.py"},
        {"type": "file", "file_id": "file_def456", "mount_path": "/config/board/pins.json"},
    ],
)
```

The files appear at `/mnt/session/uploads/src/main.py` and `/mnt/session/uploads/config/board/pins.json`. Each path should start with `/`, and one session supports a maximum of 500 files.